**Q: When I message Claude directly instead of in a channel, it's using my own account, isn't it?**

Yes. With Claude Tag, direct messages work differently from shared channels. A DM runs on your individual claude.ai account, with your connectors, your credentials and your name on the result. Shared channels instead run under an agent identity, meaning accounts that belong to Claude and are set up by an admin. Anthropic says this makes DMs the right place for tasks and tools that should never live in a channel, such as email drafts or software that only you have a license for.